**Q: Two of my colleagues joined the customer demo. I take it the Common Room call-prep skill leaves them out when it logs the call?**

That's right. After a call, the Common Room plugin's call-prep skill deals with external attendees only and never logs activities on the seller's teammates. Each external attendee is looked up by email with `commonroom_list_objects` to match them to an existing record. For anyone who isn't found, the skill offers to save them with `commonroom_create_object`. Saving is an offer because, in this after-call step, nothing is written to Common Room without the seller's approval.